**Isn't noisy data better than no data?** Some scores from our Claude-powered invoice extractor's eval look suspicious, but I figure iterating on it beats doing nothing.

It can be worse than doing nothing. Hill-climbing means running an eval, reading the failures, changing the app and running again. If the harness misreports, each round tunes your extractor to a measurement artifact. The number rises, you declare victory, and you ship nothing real. That is why the `/claude-api hillclimb` flow asks for proof that the eval is trustworthy, beyond the fact that it runs, before you spend a single round. One example of such proof is recomputing the headline number yourself from the raw per-case results instead of trusting an aggregate field.